# Is the Claude Tag BigQuery connector the right fit? Questions and answers

**A team wants to ask questions about warehouse data in a shared channel. Does this connector do that?**
Yes. Once BigQuery is connected to Claude Tag, Claude can run read-only queries against the organization's datasets in any channel where the connector is on.

**Whose permissions does a query use?**
Claude's own. It signs in with a Google Cloud (GCP) service-account key set up for it, not with the credential of a person.

**Is this the same thing as a member's personal connector in claude.ai?**
No. The Claude Tag connector calls BigQuery's HTTP API and is separate from members' personal claude.ai connectors.

**Can Claude use it to load data, or to create and delete tables through the API?**
It is a poor fit for that work. The access tokens Claude gets from the key carry only Google's `cloud-platform.read-only` scope, so Google refuses BigQuery API calls that create or delete tables or run load jobs.

**Does the read-only scope make the service account's roles unimportant?**
It does not. Queries still run with whatever those roles allow, so the roles granted on datasets decide what a query can reach.

**Do ongoing conversations have to restart after the connector is added?**
A restart is not required. New threads pick up the BigQuery connector on their own. In a thread that already exists, a member asks Claude to use the service by name, mentioning BigQuery in the request.